**Q: I moved my Amazon Bedrock app from a 0.x release of the Anthropic Python SDK to v1, and my stream loop never sees the invocation metrics event anymore. Did I break something?**

Your code is fine, because this is a deliberate change in v1. The `0.x` releases yielded every streaming event that the Bedrock API returned. Version 1 skips streaming events that it does not recognize, so they never reach your loop. The only known event affected is `amazon-bedrock-invocationMetrics`, which matches what you are missing. If your application made use of that event, the SDK maintainers ask that you open an issue to let them know.